**Context7 plugin: where it lives and who maintains it**

Context7 is a third-party plugin for Claude Code. It is kept in the `external_plugins/context7` folder of claude-plugins-official, a GitHub repository run by Anthropic. Upstash maintains the plugin. Its source code, along with the full plugin that includes skills, agents and commands, is published in a separate GitHub repository, upstash/context7. The claude-plugins-official README warns users to make sure they trust a plugin before installing, updating or using it, because Anthropic does not control the MCP servers, files or other software that plugins include.